**A question before a running command loses the network**

A command running in the Claude Code sandbox can be using network access at the moment the user issues a slash command that would take that access away. Version 2.1.353, dated December 18, 2026, put a question to the user ahead of that loss. The slash command that began asking first was `/background`.